A design review for a weather-station data logger written in Rust includes one line item: let Claude query sensor history through a few functions, display its answer as it forms, and have the SDK drive the back-and-forth automatically. A teammate saw exactly that in a Python project and assumes it carries over.

It does not. The Python project used the tool runner, a beta SDK helper that runs tools when Claude requests them and can yield a stream of events for each turn. The Claude Rust SDK has no tool runner of any kind, so a streaming one is not available either.

Rust code uses the manual tool-use loop instead. The application itself parses the `tool_use` blocks in Claude's response, executes the matching functions, formats `tool_result` responses, and manages the conversation. The estimate should budget for writing that loop.